Running commands, handling files and reaching the web are all covered by built-in tools in Claude Managed Agents. Shell commands go through `bash`. Files are handled by `read`, `write` and `edit`, and searches by `glob` for file patterns and `grep` for text. Web access comes from `web_fetch` and `web_search`. These eight tools are the contents of `agent_toolset_20260401`.